The **Certificates** list on a tunnel's page, which an Owner or Primary Owner opens from **Organization settings > Tunnels** in claude.ai, serves as the reference for checking an install's certificate authority (CA). Print the fingerprint of the CA that your Claude Enterprise MCP tunnel install uses and compare it with what **Certificates** shows. If that CA isn't active on the tunnel, Anthropic rejects the proxy's certificate, and the proxy logs `tls handshake failed` for each request.